# The database remembers only the day of the backup

A restored database puts self-hosted Claude Managed Agents back at the moment when the backup was taken. Agents, environments, vault credentials, and sessions all return to that state, so every later edit to them is undone. An operator has to repeat those edits against the restored server. An agent that someone archived after the backup, for instance, needs to be archived a second time.

This rewind explains the order of work. The old server starts alone, with no sandboxes, so that the restored records can be corrected first. The later changes are redone next, and then the `/workspace` files worth keeping are copied out. Sandboxes start only after those three steps.

Environment keys, which workers authenticate with, are rewound too. A key that was revoked after the backup works again until it is revoked once more. From the old archive's top directory, pass the environment ID as `-env` and the key ID as `-key-id`:

```bash
echo "$ANTHROPIC_API_KEY" | ./cma-server-admin revoke-key \
  -base-url http://127.0.0.1:8400 -env env_01595EKxaaTTGwwY3kyXdtbs \
  -key-id etok_01AbCdEfGhIjKlMnOpQrStUv -key-file -
```

The server's encryption key needs attention before the server starts. If it was rotated after the backup, the server must have two keys in its Secret or `.env`:

| Variable | Value |
|---|---|
| `CMA_STORE__CREDENTIALS_ENCRYPTION_KEY` | The newest key |
| `CMA_STORE__CREDENTIALS_ENCRYPTION_KEYS_RETIRING` | The key that the server had when the backup was taken |